Auto-reload is a billing feature in the Claude Console that lets an account set a threshold at which the card on file is automatically charged to replenish usage credits. Claude API organizations with standard rate limits are advised to turn it on and configure it on the Billing page (platform.claude.com/settings/billing). Its limits deserve careful thought. They ensure continuous service, and they also serve as a safeguard against unexpectedly high usage from leaked API keys or mistakes in code.